**`/code-review ultra` with no argument**

Run without an argument in any git repository, `/code-review ultra` starts ultrareview, Claude Code's research preview cloud code review, on the diff between your current branch and the default branch.

```text
/code-review ultra
```

The reviewed diff includes uncommitted and staged changes, so work that hasn't been committed yet is part of what the reviewer agents examine.